To make kept configuration refer to the replacement for a compromised Claude Enterprise MCP tunnel, you swap in the new ID and domain, plus the new token's Secret if you install with Helm. This applies only when the old banner didn't say "This is a beta tunnel," and the edits come before the install. The settings are:

| What changes | Helm | Docker Compose (`.env`) |
| --- | --- | --- |
| Tunnel ID | `tunnel.id` | `TUNNEL_ID` |
| Tunnel domain | `tunnel.domain` | `TUNNEL_DOMAIN` |
| New token's Secret | `tunnel.connectTokenSecret` | No matching edit |